Samira has just joined a web agency and is new to Claude Code in VS Code. She knows there are shortcuts that begin with a slash, but she cannot guess what each one does from its name, and she does not know where to find the full list.

The Slash commands dialog answers this, and Claude Code 2.1.336 improved it in the VS Code extension's new look in three ways. Each command now says what it does. Typing `/help` opens the dialog. And `/skills` lists skills first.

To browse, Samira types this in the chat:

```
/help
```

When a teammate tells her to look for a particular skill, she types this instead, and skills come at the top:

```
/skills
```

These improvements apply to the new look, which the Claude Code changelog treats separately from the old look.